**`model`, `effortLevel` and `modelSettings`: keys Claude Code reads once**

`model`, `effortLevel` and `modelSettings` are Claude Code settings keys that are read only once, at session start. Editing them in a settings file doesn't reach a session that is already running, unlike most other keys. To change the model mid-session, use `/model`. To change effort mid-session, use `/effort`. Some admin-side keys also wait for a restart, and `requiredMinimumVersion` is one of them.